Someone who wants to debug and resolve issues using telemetry held in Datadog can do that work from inside Claude. Requests are written in natural language, and they can cover three kinds of activity: analyzing the telemetry, investigating it and acting on it. The integration offered for this on Claude's marketplace at claude.com is the Datadog connector.